**Q: I'm new to this. My backend makes several Zoom API calls in a row, and I figured I'd just start running them and return a generic error if one gets rejected. Is that the recommended way?**

No. The authorization-patterns reference in the partner-built Zoom plugin (part of Anthropic's knowledge-work-plugins repository) recommends something different on both counts. Its "validate upfront" practice is to check all permissions before starting the chain, since each step may require different scopes (OAuth permissions such as `recording:read`). Its "fail fast" practice is to return a clear error message that states the required scopes. One of its example patterns for your own backend throws this error, where `op` is an operation object with a `name` and a `requiredScopes` list:

```javascript
throw new Error(`Missing required scopes for ${op.name}: ${op.requiredScopes.join(', ')}`);
```